**Multiple ZIP files in a large Claude data export**

A large Claude data export may split its artifact list, the list of links to the user's artifacts, across several ZIP files. Each ZIP file should be unzipped into its own folder, because the parts may overwrite each other. An export that arrives as three ZIP files, for example, calls for three separate folders.